**Session metadata is absent after claiming work**

A spawn script that looks for `metadata` in the JSON it receives from `ant beta:worker poll --on-work` won't find the session's file references there. In the Claude Managed Agents beta, metadata stays on the session and has to be fetched separately. The object your script received is the claimed work item from the self-hosted environment's queue, which supplies the session ID for that lookup but leaves the metadata out.